**Comparison: the audit plan's order and the runbook's order in the single-agent-loop-kit example run**

In Anthropic's `anthropics/single-agent-loop-kit` repository, the Tamberwick Home support desk example starts as a router with six subagents. For the run of 2026-10-08, the audit wrote `plan/PLAN.md`, which holds a verdict per subagent, the eval and the worklist. Beside it, `plan/inventory.tsv` gives each subagent a row with the evidence for its verdict. Both files are in `examples/support-desk/example-run/`.

The plan and the runbook disagree about which fold, meaning the move of a subagent's work into the main agent, comes first.

| | Plan's default order | Runbook |
| --- | --- | --- |
| Which of the two folds leads | `orders` and `shipping` | `returns` |
| Detail | The audit's verdict for the pair is a merge, and the worklist does it as one fold of both straight into the main agent | Returns is the smallest change to watch |
| Run on 2026-10-08 | No | Yes |

The run followed the runbook, and the returns fold was its only change. The other worklist items and `single_loop/` were left unrun. The as-tool change came later as a separate run, kept in `as-tool/`.

The results folders reflect that scope. `results/baseline/` has 24 graded rows and 24 traces for the starting system. `results/v1/` has the same for the returns fold, along with `change.md`, a one-line note of what changed. The code behind v1 is in `fold-returns.diff`.